A client assertion, in signing in with Claude (beta), is a short-lived JWT that your identity provider issues to your back end. The back end sends it to prove that a request to `auth.claude.com` comes from your app. AWS, Google Cloud, and Kubernetes are examples of identity providers. Another OpenID Connect (OIDC) provider works as a federation issuer if it lets you set the JWT's audience.